**Server won't come up after jumping from 0.15.0 to 0.20.0 of self-hosted Claude Managed Agents. I still have `CMA_INFERENCE__ATTRIBUTION` in the environment. Related?**

It's enough to cause that failure. When you upgrade from 0.15.0 or earlier, the server doesn't start while the attribution setting is present, in either form: `inference.attribution` or `CMA_INFERENCE__ATTRIBUTION`. The fix is to delete it, so check both places in case your deployment has the setting twice.

In releases after 0.15.0, every model call that the server makes to the Claude API includes the session ID, the agent ID, and the environment ID. That happens on each call without the old setting.